Sixteen categories of Braze tools are reachable from Claude through a single marketplace connector. Campaigns, canvases, and catalogs are among those categories, as are events, KPIs, templates, and the media library, and the listing indicates that there are others it does not name in its description. That 16-category coverage belongs to the Braze connector, found at claude.com/marketplace/plugins/braze.